`ToolError`, which a tool's `run` function throws in the Anthropic TypeScript SDK to report a failure to the model, must be given either a string or text blocks. The restriction comes from the Claude API, which rejects an error tool result that holds any other content. The class belongs to the SDK's beta resources, and a string argument looks like this:

```typescript
import { ToolError } from "@anthropic-ai/sdk/resources/beta/messages";

throw new ToolError(`Failed to load page: ${result.error}`);
```